**My understanding is that the nda-review skill doesn't insist on a backup exception in the return-or-destroy clause, and leaves it to each team. Have I got that right?**

Yes. In the commercial-legal plugin of Anthropic's claude-for-legal repository, the nda-review skill tells Claude to check whether the NDA's destruction/return clause includes an exception for standard backup and archival retention systems. It calls this the backup and archival carveout. The skill notes that teams differ: some require the carveout and will push to add it, while others accept an NDA without it. Claude is therefore told to apply the team's position from its playbook, `~/.claude/plugins/config/claude-for-legal/commercial-legal/CLAUDE.md`, and to ask when the playbook doesn't address the point.